**Base64 image source on the Claude API**

A base64 source places an image directly inside a Claude API request. Base64 is a way to write any file as text, and it is needed because a request is JSON, which is text. It suits an image that has no public URL. In Python, open the file with `"rb"`, encode it, and put the result in `data`. The `media_type` field states the image's format.

```python
import base64

with open("vision-example.jpg", "rb") as f:
    image_data = base64.standard_b64encode(f.read()).decode("utf-8")

image_block = {
    "type": "image",
    "source": {
        "type": "base64",
        "media_type": "image/jpeg",
        "data": image_data,
    },
}
```